The working directory can be different each time a Claude Code hook runs, yet the hook still has to find its script. Claude Code solves this with placeholders that anchor a path to the project or plugin root. For a project script, start the path with `${CLAUDE_PROJECT_DIR}`. For a script shipped inside a plugin, start it with `${CLAUDE_PLUGIN_ROOT}`, as in `${CLAUDE_PLUGIN_ROOT}/scripts/format.sh`. For a plugin's dependencies and state that should outlast updates, the placeholder is `${CLAUDE_PLUGIN_DATA}`.